**Which tools ship with the Euromonitor Passport connector for Claude? Exact names, please.**

There are two, listed under "Tools" on the Euromonitor Passport page in the Claude marketplace:

```
passport_ai_suggested_questions
passport_ai_summary
```

Both names are lowercase, use underscores, and begin with `passport_ai_`. They belong to the connector that brings Euromonitor International's global market intelligence into Claude and answers quantitative and qualitative market questions in natural language. Using the connector requires an active Euromonitor Passport subscription covering the industries and geographies being queried, along with approval from the Claude workspace administrator if the organization's policies require it.